# How to turn on SSH remote sessions in a third-party Claude Desktop deployment

Claude Desktop v1.40609.0 (2026-08-27) gave administrators of third-party (3P) deployments a beta key, `sshHostAllowlist`, for enabling SSH remote sessions in the Code tab.

**1. List the hosts users may connect to.** The wildcard allowed any host:

```json
{ "sshHostAllowlist": ["*"] }
```

To narrow access, list the permitted hosts instead.

**2. Know what unset and empty mean.** With the key unset, SSH sessions stayed off unless a Claude Code managed-settings file on the device already allowed hosts. An explicit `[]` was stronger when the configuration was admin-delivered (device management or trusted remote delivery): it kept SSH off even if that device file allowed hosts. On a self-configured install, the device allowlist still applied.

**3. Check the credentials.** SSH sessions worked with a gateway, a Claude API key or Foundry. Bedrock and Vertex worked when they used token-based credentials. A file-based credential kind was refused when the session started, and the message named the kind.

**4. Tell users what a dropped connection looks like.** The same release reworked SSH reconnects in Code sessions. A failing session showed the specific connection error and a Try again button, replacing the generic message or endless "Reconnecting…". High-latency links stopped dropping their own connection, a network change mid-stream was noticed within seconds, and the app quit re-dialing an unreachable host every few seconds in the background.